A consultant advising a drug developer is comparing vendors and wants to know whether Bluenote sees itself as a tool for one stage of the work or as something meant to span all of it. Anthropic's customer case study of Bluenote, a company that builds Claude-powered AI agents for life sciences organizations, records the answer from Fatima Sabar, Bluenote's CEO and Founder: "We envision Bluenote as a deeply embedded layer of intelligence that supports life sciences from discovery through development and delivery, and evolves alongside the science itself." The consultant can report that the stated ambition covers discovery, development and delivery, and that Sabar expects the product to change as the science changes. Since Sabar says "we envision," the consultant should present this as the company's vision for itself, attributed to her.